**Is the Acme Insurance claims manual in the Claude Cookbooks something I can quote for actual rental or glass limits?**

No. The file `cost_optimization/assets/policy_manual.md` in Anthropic's GitHub repository anthropics/claude-cookbooks is sample data. It is written as an internal "Auto Claims Adjudication Manual" for Acme Insurance, and Acme is a made-up company. The document looks official: it carries the ID CLM-ADJ-2024.3, an effective date of January 1, 2024, and form numbers such as CLM-118 for an Affidavit of Vehicle Theft. All of these details are illustrative. The same is true of its dollar limits and thresholds, such as standard rental reimbursement of $30/day with a $900 aggregate, or a police report for vandalism damage above $1,000. None of them are real insurance rules.